**An API key is sitting in our system prompt. Removing it loses the reasoning in hundreds of open Claude conversations. Leave it until they finish?**

Remove it now. Keeping thinking valid never justifies continuing to send a secret, injected text or personal data you must delete. Preserved thinking on the Claude API normally means a running conversation keeps the `system` and `tools` of its last successful request, but this content comes out of both in running conversations too. Then delete all of those conversations' `thinking` and `redacted_thinking` blocks, since each can repeat the text and you can't read or edit what is inside. Setting `prefix_mismatch_behavior` to `"drop_block"` is not enough, because it leaves those blocks in the stored history.